Moving a Claude agent from the Claude API to Amazon Bedrock, to Claude Platform on AWS, or to Claude Models on Google Cloud (Anthropic managed) keeps incremental previews of its response text within reach. All four platforms support these previews for all models, and on all four the support is at beta status, behind the `managed-agents-2026-04-01` beta header. The previews come from event deltas, a feature of Claude Managed Agents.